A structured blog post draft with an engaging headline, a hook in its introduction, organized sections, SEO-optimized subheadings and a clear call to action is what the README of Anthropic's Marketing plugin promises from its drafting workflow. The user supplies six details: type, topic, audience, key messages, tone and length. The same tool also handles social media, email newsletters, landing pages, press releases and case studies. Its name is `/draft-content`.